Minutes after an old workspace was archived, requests for the customers of a newsletter proofreader began failing. The product never asked for long-lived access, so it holds only short-lived tokens, and the developer fears that every customer has been disconnected.

They are still linked. With Linked billing, the Claude API beta where customers pay through their own Claude organization, requests using a customer's access token run in the app's default workspace. If the earlier default workspace is archived too soon, a customer without a refresh token loses the working access token within a few minutes but keeps the link.

After choosing a new default workspace in the Claude Console, the developer has each such customer approve again: the same approval as the first time, with the existing user profile and no unlinking. Customers who had a refresh token differ, since refreshes for them must stop and they link again.